The multiagent red-team pass is one extension that the `CLAUDE.md` of the Chat SDK × Claude Managed Agents quickstart suggests. It adds a second agent, a reviewer with no tools, to the analyst's roster, and that reviewer critiques every draft brief in a session thread. Handoff events (`session.thread_created` and `agent.thread_message_sent/received`) come in on the stream the bridge already reads, which lets them feed the activity feed. The roster has this shape:

```
multiagent: {type: "coordinator", agents: [...]}
```